**Q: What kinds of testing does the Canopy spec in Anthropic's re:Invent 2025 coding agent demo call for?**

Six kinds appear in the testing strategy of the Canopy build plan, found in the archived `riv2025-long-horizon-coding-agent-demo` repository. Unit tests cover the filter parser, date utilities and calculations. Component tests exercise key UI components with Testing Library. Integration tests run full workflows using Cypress or Playwright, and each integration test scenario is also tested manually.

Beyond those, the plan asks for cross-browser testing on Chrome, Firefox, Safari and Edge. The last kind is API integration testing, which checks data persistence through Lambda and DynamoDB.